When a Zoom integration requires deterministic backend operations as well as AI-driven interactions, hybrid routing across REST and MCP (Model Context Protocol) is the preferred choice. Two single-route choices are ruled out: sending deterministic backend automation to MCP alone, and sending AI-agent tool discovery tasks to REST alone. The Zoom plugin in Anthropic's knowledge-work-plugins repository gives these three rules as the routing guardrails of its "APIs vs MCP Routing" guide.